**Which models may I pick as the advisor when Claude Mythos 5.2 does the main work? Must it be Mythos too?**

There are two valid choices. With the advisor tool, which is in beta, the model doing the main work is called the executor. A Claude Mythos 5.2 executor accepts Claude Mythos 5.2 or Claude Fable 5.2 as its advisor, so set the advisor's `model` to `claude-mythos-5-2` or `claude-fable-5-2`. It doesn't have to be a Mythos model, but it does have to be one of those two. An advisor left on Claude Mythos 5.1 or Claude Fable 5.1 returns a 400 error, so update the advisor's model name along with the executor's.